**Claude API `messages`: strict user/assistant alternation required, yes or no?**

No. Alternation isn't enforced. When two or more messages in a row have the same role, the Claude API accepts them and combines them into a single turn. The ordering rule that does apply is about the start of the array: the first message must have the role `user`. This TypeScript array, typed with the `@anthropic-ai/sdk` type `Anthropic.MessageParam`, is valid, and its two entries count as one user turn:

```typescript
const messages: Anthropic.MessageParam[] = [
  { role: "user", content: "Here is my draft cover letter." },
  { role: "user", content: "Please make the opening shorter." },
];
```

An array whose first entry is an `assistant` message breaks the rule, whatever follows it.